# Troubleshooting async multi-agent runs built on the Cookbook recipe

These entries apply to the Claude Cookbook's async multi-agent orchestration recipe (Anthropic Python SDK, `asyncio`, `claude-opus-4-8`). Every tool named below is a custom tool defined by the recipe. A lead agent coordinates helpers, `hub.status` records each agent's state, and `helpers` maps helper names to their tasks.

**Only one helper appeared after `create_subagents`.** The handler makes one helper for each string in `per_subagent_instructions`:

```python
per = block.input.get("per_subagent_instructions") or [""]
```

An absent or empty list therefore gives a single helper. Three helpers need three entries, and each one starts from `f"{base}\n\n{suffix}".strip()`, the shared instruction plus its own entry.

**`get_status` answers "(none)", or the lead is missing from the list.** Both results are by design. The tool takes no input, prints one `name: status` line per helper (active, idling, done or crashed) and filters out the lead. With no helpers registered, it falls back to "(none)".

```python
async def _status(block):
    return "\n".join(f"{n}: {s}" for n, s in hub.status.items() if n != "lead") or "(none)"
```

**`kill_subagents` answers "no matching active helpers".** No ID in `subagent_ids` (a required array with `minItems` 1) passed this test:

```python
if sid in helpers and not helpers[sid].done():
```

Unknown names fail it, and so do helpers that have already finished. A helper that passes is cancelled, marked "done" in the hub, removed from `helpers`, and awaited through `asyncio.gather(..., return_exceptions=True)`. Killing it a second time finds no match.

**The lead never called `wait_for_message`, yet it knew what the helpers said.** Incoming messages ride along on the result of other tool calls too. The published sample run of the fixed three-agent team, configured for Claude Opus 4.8, shows this. The lead made two `send_message` calls and no waits, while each helper made one send and one wait. The helpers' introductions reached the lead appended to its own send result.